Updates, scaling and availability become the vendor's job when a Claude Code user connects to a service through a remote MCP server instead of a local one. MCP servers are what expose a service's tools and resources to Claude Code. The user's part is to add the vendor's URL, and no manual setup follows. For these reasons, Anthropic's June 18, 2025 announcement presented the remote kind as needing less maintenance than local servers.